**I'm new to Claude Managed Agents and I see several ways to hook up MongoDB. How do I pick?**

The Claude Cookbook's MongoDB Atlas recipe describes three paths, and they differ in what the agent can reach:

- **Path A, a host-side custom tool.** Your application runs the query when the agent calls the tool. The query set stays fixed and the secret stays in your backend. This is the safest default.
- **Path B, in-sandbox pymongo.** The sandbox gets direct database access. Use it only with a self-hosted sandbox, since on a cloud sandbox the connection string would land in session history.
- **Path C, a self-hosted MongoDB MCP server.** The agent gets the broadest query surface, and you have to run a server.

When in doubt, stay on Path A, which the recipe uses throughout.